**Q: I need to tweak a bunch of our Claude Enterprise groups. Do I really have to open each one separately?**

No. In the groups list under Organization settings > Groups, tick the checkboxes beside the groups you want, and an "Edit settings" button appears so you can change settings for all of them together. For a single group, click it in the list to bring up its edit form. There you can modify the group name, display name, custom role assignments, and visibility settings, and add or remove members. Groups synced from your identity provider via SCIM are an exception: you can't rename them in Claude, and their membership is handled in the identity provider.